**Showing which background watches are running and when they expire**

For an internal operations dashboard, Hana wants a row for every background watch her Python agent starts, with an identifier and an honest expiry time. So far she has copied the deadline from the request, and it is sometimes wrong.

The output of the `Monitor` tool in the Claude Agent SDK for Python gives her better values. `taskId` is the ID of the background monitor task. `timeoutMs` is the watch's effective deadline in milliseconds, which can be lower than the requested `timeout_ms` because the effective deadline tops out at 1800000.

```python
def dashboard_row(output: dict) -> str:
    minutes = output["timeoutMs"] / 60000
    return f"{output['taskId']}: ends within {minutes:.0f} min"
```

Two more keys appear, both typed `bool | None`. `persistent` is False, since every watch has a deadline, so Hana needs no "runs forever" state. The other is `keptInSandboxByCheck`.